After a rebrand, the invoicing product Farah manages has a new name, but its connector still appears under the old one in the Claude connector directory. She wonders whether a live listing can be renamed at all.

It can. The display name is among the fields an author edits on the listing's submission detail page in the dashboard at claude.ai/directory/manage. Two warnings come with it: renaming a published server affects existing users, and the change requires re-review. Farah enters the new name, saves, and submits it. The change shows as pending until a reviewer approves it, so she avoids promising an exact switchover time and tells her customers that the name will change.

The rename does not extend to the listing's address. The URL slug, which determines the listing URL, is permanent after publication.